**Worked example: closing the books and checking a risk limit**

Consider a hypothetical investment firm that follows the practices in Anthropic's guide "The AI investment firm." It has two jobs in view: closing the books, and checking whether a position breaches a risk limit.

*Closing the books.* The firm treats this as a core process, so measurement comes before the agent does. It records how long the people doing the work today need and how often they get it right. Days to close the books is one of the baseline measures the guide suggests. For a different process, the guide offers hours to get from an earnings print to a position. The team then draws on its real work to build a test set for the process, and it scores the agent against the human baseline or against a desired output. Scored tests of this kind are known as evals.

*The risk-limit check.* This job is a rule-based calculation with exactly one right answer, like working out how much an investor owes in fees. The guide says that such tasks run as deterministic code, which means that identical data always produces an identical answer and that the logic can be tested and audited. Claude can write the program, and it can also write the tests that check the program.

*A flag is raised.* Suppose the program reports a limit breach. In the guide's practice, Claude then looks into the flagged problem and explains which trades caused it.